The priority-based fallback in the Claude Cookbook's chief of staff notebook (Python) locates the plan that a Claude Agent SDK agent produced under `permission_mode="plan"`. It tries the message stream first, captured Write tool calls second, and Claude's internal plan directory `~/.claude/plans/` third. When all come up empty, it raises a `RuntimeError` naming the places checked and any paths the Write tool tried to save to, which are held in `write_tool_paths`:

```python
error_msg = "Could not extract plan content from any source!\n"
error_msg += " Sources checked: message stream, Write tool, ~/.claude/plans/"
if write_tool_paths:
    error_msg += f"\n Write tool attempted to save to: {write_tool_paths}"
raise RuntimeError(f"Plan extraction failed: {error_msg}")
```